Importing a project into Cowork can produce a name clash with a project that is already in the user's list. To bring the imported sessions into the project that already carries the name, choose **Merge into existing**. The original description stays on top, and any description that arrived with the import is added beneath it. Ready-made projects that an organization provided are treated differently, since their own description is retained.